Hobbyists ask a sewing-pattern finder things like "which free patterns suit stretch denim?" The agent runs a few searches and replies. Its developer wants quick, capable answers for this everyday work and would like each search session to burn fewer tokens.

Claude Sonnet 4.6 was released on February 17, 2026 as Anthropic's latest balanced model, combining speed and intelligence for everyday tasks. The detail that matters here is that Sonnet 4.6 delivered improved agentic search performance while consuming fewer tokens.

It launched with two further capabilities. Extended thinking was supported, which the developer could turn to for harder sizing questions. A 1M token context window was also supported, and it was in beta at launch. That window left beta for Sonnet 4.6 on March 13, 2026, at standard pricing and with no beta header required.